**Q: My understanding is that Kikoff got more from Claude Tag after it stopped making Claude wait for a mention. Is that so?**

That's correct. Anthropic's "The Claude Tag guide for startups" says the fintech startup Kikoff began with Claude contributing to Slack conversations only when mentioned, and that the biggest wins came once the team let Claude jump in on its own. The guide gives the example of a broken sign-up. Claude traced the failure to a backend change, sized the impact and named the team that owned the fix. It also opened a draft pull request so the app would fail softly in the meantime.